Before pasting an HTTP trace from the Anthropic CLI (`ant`) into a bug report, read it through. Prompts, uploaded files and vault secrets appear unmasked in request and response bodies, and so do response headers and any request header outside a fixed list, a token in `ANTHROPIC_CUSTOM_HEADERS` included. Only `Authorization`, `X-Api-Key`, `Cookie` and a few other request headers are redacted. The trace goes to stderr and is switched on by the global `--debug` flag:

```sh
ant beta:agents retrieve --agent-id agent_01... --format json --debug 2> trace.log
```